**Which work repeats on a cluster with three environments?**

With three self-hosted Claude Managed Agents environments on one GKE cluster, the values edit, the sandbox chart switch and the owner-reference update each happen three times. Substitute the right namespace, Helm release, values files and `--set` options for each switch. The loop that writes objects back under the new API already reaches all namespaces, so it needs no per-environment copy, and the patches to `storedVersions` are a once-per-cluster job. That split holds throughout the move to Agent Sandbox `v1beta1`.